**My C# `Run` code has the answer as a number. How do I hand it back?**

*I've used the Claude API for a while but not the C# SDK's beta tool runner. My tool adds two values. I was about to write `return a + b;` inside `Run`.*

Return text wrapped in a task. The `Run` delegate of a `BetaRunnableTool` has the form `(toolUse, _) => { ... }`. Claude's arguments arrive in `toolUse.Input`, indexed by parameter name: `GetDouble()` reads a number, and `GetString()` reads a string, as in `toolUse.Input["location"].GetString()`. A number has to be encoded as a string before it is returned, so interpolate the sum and pass it to `Task.FromResult<BetaToolResultBlockParamContent>`.

```csharp
Run = (toolUse, _) =>
{
    var a = toolUse.Input["a"].GetDouble();
    var b = toolUse.Input["b"].GetDouble();
    return Task.FromResult<BetaToolResultBlockParamContent>($"{a + b}");
},
```